**Q: The employees in the Claude Cookbook's Text to SQL notebook are random, so won't rerunning the setup cell give me different rows every time?**

Not while the database file exists. The Python setup in the Claude Cookbook guide "Text to SQL with Claude" (published September 23, 2024) builds its SQLite test database only when `os.path.exists(DATABASE_PATH)` is false. In outline:

```python
import os
import sqlite3

DATABASE_PATH = "data/data.db"

if not os.path.exists(DATABASE_PATH):
    with sqlite3.connect(DATABASE_PATH) as conn:
        cursor = conn.cursor()
        # create tables and insert rows here
else:
    print("Database already exists. Skipping creation and population.")
```

Inside that branch, `cursor.executescript` runs the `CREATE TABLE IF NOT EXISTS` statements and `cursor.executemany` performs the inserts: 10 fixed departments and 200 randomly generated employees. When the file is already present, both creation and population are skipped, so your existing rows stay as they are.